Before your back end marks a Claude API request for a customer to pay, check whether it uses billable code execution features. If it does, your organization has to be the payer, because the API answers with a 400 when such a request bills a customer. An app can therefore charge most of Acme's Messages API calls to Acme while covering these particular calls itself, unless Anthropic has limited its organization to billing customers. The restriction belongs to Linked billing, which is in beta as part of Claude Platform OAuth.